**Two lifetimes in Claude Managed Agents: the connection and the session**

Data in Claude Managed Agents (beta, header `managed-agents-2026-04-01`) follows one of two clocks, and knowing which one governs an event tells a developer what can be fetched later.

The short clock is the stream connection. Event deltas, the `event_start` and `event_delta` events that preview response text during generation, are delivered only to the connection that asked for them and only while it remains open. Closing it ends delivery. A fresh connection gets no replay, whether it reads the session-level stream or the stream of a single session thread.

The long clock is the session. Sessions are stateful resources, and a transcript stays until you delete it. Recovery from a dropped stream draws on this stored side. Suppose a connection fails while a preview reads "The repository holds". The client reopens the stream and lists the event history. Every buffered event emitted during the outage is there, including the complete `agent.message` that the preview had been building toward. The deltas themselves are gone, and the client does not need them, since the buffered message has the full text.

The data-handling terms are set for the product as a whole. Managed Agents is not eligible for zero data retention (ZDR), apart from self-hosted Managed Agents under Legacy ZDR. It is also not eligible for HIPAA, a status shared by all Managed Agents sub-features, including event deltas. The endpoints covered are `/v1/agents`, `/v1/sessions`, and `/v1/environments`.